Anthropic's "Using LLMs to secure source code" (May 27, 2026) recommends three threat-modeling practices:

- Consider the security policies that dependencies publish, such as vLLM's `security.md`, SQLite's "Defense Against the Dark Arts" and ImageMagick's security policy, directly rather than rebuilding a policy from scratch.
- Name what is trusted, such as config files or authenticated clients, in the threat model.
- Keep a `THREAT_MODEL.md` in the repo and update it as code changes, so the discovery agent can read it before searching and skip known non-issues.